**Three drafts of one reconnect function for Claude Managed Agents**

A TypeScript worker follows a long session and must survive dropped connections.

**Draft one** reopens the stream and reads from it. It loses events silently. The stream is SSE (server-sent events), which has no replay, so the new connection starts from "now" and the gap is never filled.

**Draft two** closes the gap. It awaits `client.beta.sessions.events.stream(session.id)`, leaving the stream open and buffering server-side, then iterates `client.beta.sessions.events.list(session.id)` for the full history, recording the IDs of processed events, and tails the stream last. Its live loop, however, starts with:

```ts
if (seenEventIds.has(event.id)) continue
```

This can hang. If the event that ends the turn was returned in the history, its ID is in the set, the copy on the stream is skipped, and no `break` ever runs.

**Draft three** keeps the same order of calls and narrows what the dedupe controls:

```ts
const seenEventIds = new Set<string>()
const stream = await client.beta.sessions.events.stream(session.id)

for await (const event of client.beta.sessions.events.list(session.id)) {
  if (!event.processed_at) continue
  seenEventIds.add(event.id)
  handle(event)
}

for await (const event of stream) {
  if (!('id' in event)) continue
  if (!seenEventIds.has(event.id)) {
    seenEventIds.add(event.id)
    handle(event)
  }
  if (event.type === 'session.status_terminated') break
  if (event.type === 'session.status_idle' && event.stop_reason.type !== 'requires_action') break
}
```

Duplicates no longer reach `handle`, yet both terminal checks examine them. The only `continue` left in the live loop is for live previews, which carry no ID.